Nobody sits at a keyboard when a hotel chain's pipeline onboards a new property, so an interactive login to the property's just-created workspace is not an option. The concierge agent still has to be applied there by a second Terraform configuration, and that run needs a credential for the new workspace.

The Anthropic Terraform provider, in beta, covers this with Workload Identity Federation. The first configuration, the one that creates the workspace, can also create a federation rule (`anthropic_federation_rule`) for it. The second configuration then uses that rule as its credential to manage Claude Managed Agents resources in the workspace.

One more resource is required in the first configuration. The rule has a service account, and that account must be added to the workspace with `anthropic_workspace_service_account`. The second configuration also sets `workspace_id` in its provider block, which stops the provider if the credential acts somewhere else.